**`number_format` on new formulas**

`number_format` controls whether a cell displays as a date, a percentage or a currency amount. Anthropic's xlsx skill says that every new formula written with openpyxl needs its own `number_format`, because nothing infers one. A formula left without it shows its raw result: a date appears as a number like `45337`, and 30% appears as `0.3`.